Persistence and transparency in a long investigation come from having Claude keep a written record: a hypothesis tree or a research notes file that it updates along the way. Better calibration comes from recording confidence levels in progress notes. Add several competing hypotheses formed as data arrives, regular self-critique of approach and plan, structured searching, and a systematic breakdown of the task, and you have the contents of Anthropic's sample prompt for complex research. It is written for Claude's latest models, including Claude 4.6 and later, and supports methodical coverage of large corpora.